Two administrators share responsibility for Claude at an architecture studio. One returns from leave and hears that a skill version was let through even though its automated check had gone against it. She keeps a handwritten list of such exceptions, and this one isn't on it.

The Compliance API activity feed holds both parts of the story. `claude_skill_security_scan_completed` is recorded when a security scan of a skill finishes and produces a verdict. `claude_skill_security_scan_override_updated` is recorded when an administrator allows a skill version despite that verdict, and also when the allowance is revoked, so this type does not always mean that something was let through.

```
GET /v1/compliance/activities?activity_types[]=claude_skill_security_scan_completed&activity_types[]=claude_skill_security_scan_override_updated
```

A skill that works as a plugin records `claude_plugin_security_scan_completed` and `claude_plugin_security_scan_override_updated` instead.